**Two variants of our Claude-powered off-topic filter: one misses fewer bad posts, the other wrongly hides fewer good ones. Can't the eval just declare a winner?**

Which side of that tradeoff matters is a product decision, and it belongs to you as the app's owner. The eval report's job is to make the tradeoff visible. It does that by giving each cell of the confusion matrix, the grid of true labels against predicted labels, its own column instead of folding everything into one score.

Laid out that way, you can compare the variants directly and see where one gained and where it gave something up, for instance recall traded for precision or a changed false-positive rate. Then you decide whether missed off-topic posts or wrongly hidden good posts cost your forum more.